**What a self-hosted sandbox has installed**

A self-hosted sandbox in Claude Managed Agents (beta) contains whatever your worker provides and nothing more. The worker is the program you run on your infrastructure to execute the agent's bash and file tool calls. The preinstalled runtimes and packages of a cloud sandbox, which Anthropic operates, are not part of this option, so you give them up when you self-host.